**Q: After an AI-ported codebase finally compiles, how do the agents know what to fix next?**

They run it and let the crashes set the agenda. In the six-step process from Anthropic's July 16, 2026 article "How Anthropic runs large-scale code migrations with Claude Code," step 5 is running the program, and crashes from the smoke test serve as its mechanical source of truth. They play the same role that the compiler's error list plays in step 4: a to-do list produced by a tool rather than by someone's judgment. The fix to the loop was to sort issues into categories. Crashes are grouped by root cause, and adversarial subagents review those groups.